**`DELETE /v1/memory_stores/{memory_store_id}/memories/{memory_id}` for pruning**

`DELETE /v1/memory_stores/{memory_store_id}/memories/{memory_id}` removes one memory from a Claude Managed Agents memory store (beta). Using it on stale or redundant memories before the store fills up keeps the store under its 10,000-memory limit. The CLI command is `ant beta:memory-stores:memories delete`. In Python, with `mem` as the memory to prune and `store` as its store:

```python
client.beta.memory_stores.memories.delete(
    mem.id,
    memory_store_id=store.id,
)
```